**Q: MyBills AI coverage: just a handful of big companies, I assume?**

It's wider than that. According to its listing in the Claude marketplace, the search in MyBills AI works across 300+ billers all over India. A biller here is the company that issues your bill, and the bill types covered are electricity, water, piped gas, mobile postpaid and broadband. To look for yours, type the bill type or the company name, for example Water or Airtel Postpaid, and find your company in the numbered list. The 300+ figure is the listing's own claim about the plugin.